A user of Claude Desktop on third-party (3P) may see Claude upload a file from a Code session's folders to a page in the built-in browser with no request for approval. That is how most such uploads go when the session runs in Auto mode or bypass permissions mode. Those two modes still ask the user about a file located elsewhere on the device, except when the safety classifier has already reviewed and allowed that upload. Uploads from local Code sessions exist in Claude Desktop 19.39161.0 or later.